**Q: One of our remote MCP servers vanished from Claude Desktop on 3P after I edited its OAuth block. I removed the client ID but kept the other fields, figuring it would fall back to auto-registering. What happened?**

The leftover fields most likely caused the app to drop the entry. In a bring-your-own-client `oauth` object within `managedMcpServers`, the fallback to automatic client registration happens only under a strict condition. Without `clientId`, the object may set just `scope`, `appendOfflineAccess` and `additionalRedirectReferrerHosts`. If any other member is present, for example `clientSecret`, `authorizationServer` or `tenantId`, and `clientId` is missing, the app discards the whole server entry.

You can fix it in either of two ways. Restore `clientId` if the provider requires a client you registered, or remove every member except those three so that the app registers a client automatically.